Whether a user asks about yarn weight, needle size or sleeve shaping, a knitting pattern helper displays exactly the same reference: the entire pattern, from cast-on to finishing. Its Python code glues all paragraphs together before sending them to the Claude Messages API:

```python
"content": [{"type": "text", "text": "\n".join(paragraphs)}]
```

That line explains the symptom. The pattern is sent as a `search_result` block, the format that lets Claude cite an application's own content, and citations cover whole text blocks. With everything in a single block, every citation of that result returns the full text in `cited_text`, whichever sentence the answer from `claude-opus-5-6` drew on.

The `cited_text` field is not counted toward output tokens, but a full pattern tells the knitter little about where to look. Sending one block per paragraph allows narrower citations:

```python
"content": [{"type": "text", "text": p} for p in paragraphs]
```